A game-modding helper sometimes seems to forget its plan after the router moves a chat from Claude Fable 5.1 to Claude Opus 5. The developer searches the response headers for an explanation and finds none.

The cause is the Claude API's model check: a `thinking` block's `signature` records which model produced it, and a block that the current model cannot read is dropped. Claude Opus 5 cannot read Claude Fable 5.1's blocks. With the preserved-thinking beta header on the request, each dropped block is reported like this:

```
{"type": "thinking_dropped", "reason": "model_binding_mismatch", "path": ...}
```

The developer should turn the beta header on and log entries with this `reason`. The diagnosis header is the wrong place to look. It belongs to the prefix check, which detects edits to earlier conversation, and a model-check drop produces no such header.